**Blocking users' own machine-creation commands in Claude Desktop**

Users can add `sshHostCommands` entries, the settings that run a tool to create a remote machine, in their own settings. An administrator who wants only the organization's entries to work uses the value `"hooks"` in the `strictPluginOnlyCustomization` key:

```json
"strictPluginOnlyCustomization": ["hooks"]
```

Where the key already holds an array, `"hooks"` joins the existing values. Check the side effect first: depending on which other managed sources are in place, Claude Code hooks defined in user, project, and local settings may stop as well.